A developer who wants a Claude Managed Agents agent to run at a particular effort level sets that level while creating the agent. The value belongs with the other model settings, so it is nested in the agent's `model` object under the name `effort`. Managed Agents gained this option on July 22, 2026.